# Review comments on a draft Claude Tag rollout runbook

The draft under review, for bringing Claude Tag (`@Claude` in Slack) to a company workspace:

```
1. Send "@Claude connect" in #partners to get a pairing code.
2. If no code comes back, keep resending.
3. At "Buy usage credits", select Skip; channels are now live.
4. Add the CRM connector.
5. Test it in the thread we opened yesterday.
```

**Line 1.** `#partners` has guests. Claude may answer with a message about guests there, or about sharing if a channel spans workspaces. Choose a guest-free channel that belongs to a single workspace.

**Line 2.** Add a branch for "…installation is out of date". A Slack admin has to approve the update or reinstall the app before sending `@Claude connect` again.

**Line 3.** **Skip** lets setup continue, but nothing runs in channels until the balance is funded. **Buy usage credits** replaces the spend limit picker only for organizations paying by card in US dollars with no credits loaded. Invoiced organizations and other currencies get the picker regardless of balance.

**Line 4.** Add verification. At `claude.ai/admin-settings/claude-tag`, open **Channels** under **Claude's access** and select the channel, or its workspace when the channel isn't listed. The **Claude's access** table covers inherited access too, with origins in the **Inheritance** column. A missing connector can be added to the channel, its workspace, or a bundle that applies there.

**Line 5.** Yesterday's thread predates the connector and isn't told about it, so Claude may say "I can't reach…". Start a new thread, or name the CRM in the request.